**Why an attestation on a security control is no longer in effect**

An attestation shown in the Claude Compliance API security posture results can be out of effect for three named reasons, reported in its `state` field by priority. Highest is a check that passes and leaves no risk to accept, reported as `check_passing`. Next comes a check failing on a different value than the accepted one, or an accepted risk already recorded as ended, reported as `setting_changed`. Last is an end date that has arrived, reported as `review_due`. An attestation that is past its end date and also fails on a new value therefore reads `setting_changed`.